A platform engineer at a logistics firm already keeps her cloud setup in Terraform and wants her team's Claude agent on Amazon Bedrock defined the same way. The Anthropic Terraform provider covers this with the `anthropic_beta_bedrock_agent` resource, which manages a Claude Managed Agents `agent` on Amazon Bedrock. The provider installs from the source address `anthropics/anthropic`. It is in public beta, so breaking changes may require updates to her configuration.

Three arguments are required: `execution_identity` (an IAM role), `model` (an inference profile ID) and `name`, a human-readable name for the agent. A minimal definition looks like this:

```terraform
resource "anthropic_beta_bedrock_agent" "shipments" {
  execution_identity = {
    aws_role = { role_arn = "arn:aws:iam::111122223333:role/ExampleAgentRole" }
  }
  model = { id = "us.anthropic.claude-sonnet-5-5" }
  name  = "My First Agent"
}
```

Other arguments, such as `system` and `tools`, are optional.